Git LFS is one of several things that self-hosted Claude Managed Agents doesn't support for a session's repositories. SSH is another. The server also refuses redirects, including the one that a Git host gives for a renamed repository. URL shape is restricted too: a repository URL has exactly one owner and one repository name, which means that a repository in a GitLab subgroup can't be used.